**How to write a FHIR R4 MedicationRequest, following the `fhir-developer` samples**

These steps follow `references/resource-examples.md` in the `fhir-developer` skill of Anthropic's Claude for Healthcare plugin. The plugin is experimental, is meant for evaluation against test/sandbox systems, and is not validated for clinical use.

1. Fill in the four required elements: `status`, `intent`, `medication[x]` and `subject`. The samples use `active` for `status`, `order` for `intent` and a patient reference for `subject`.

2. Choose a form for `medication[x]`. The inline form is `medicationCodeableConcept`, which the sample codes with RxNorm:

```json
"medicationCodeableConcept": {
  "coding": [{"system": "http://www.nlm.nih.gov/research/umls/rxnorm", "code": "1049502", "display": "Acetaminophen 325 MG"}]
}
```

The alternative is `medicationReference`, which points to a separate Medication resource:

```json
"medicationReference": {"reference": "Medication/123"}
```

3. If you use a reference, look at the Medication resource it targets. Medication has no required fields. The sample has `id` `123`, puts the RxNorm drug coding in `code`, and describes its `form` with SNOMED CT `385055001` (Tablet) from `http://snomed.info/sct`.

4. Add dosing in the `dosageInstruction` array. The sample entry has free `text`, a `timing.repeat` object with `frequency`, `period` and `periodUnit`, and a `doseAndRate` array with a `doseQuantity`:

```json
"dosageInstruction": [{
  "text": "Take 2 tablets every 6 hours as needed",
  "timing": {"repeat": {"frequency": 4, "period": 1, "periodUnit": "d"}},
  "doseAndRate": [{"doseQuantity": {"value": 2, "unit": "tablet"}}]
}]
```

`dosageInstruction` is not among the required elements, and the sample that uses `medicationReference` leaves it out.